**MCP Tunnels and the session delta accumulator in C# SDK 12.36.0**

MCP Tunnels, where MCP stands for Model Context Protocol, became supported in the Anthropic C# SDK with version 12.36.0, released on 2026-07-16. Among the SDK's helpers, the same version added a session delta accumulator, which serves previews of `agent.message`. Both additions therefore date from one release.